**Continuing a Claude Code cloud session on your own machine**

To pick up a cloud session locally, run the `claude` command with the session's ID passed to `--teleport`, as in `claude --teleport <session id>`. Cloud sessions began pointing this out themselves on August 6, 2026, when Claude Code 2.1.223 added a `/teleport` hint that displays the way to continue locally.